# How to take a workspace from creation to archive with the Anthropic Python SDK

These steps use the beta resource `client.beta.organization.workspaces` in the Anthropic Python SDK. In the code, `client` is an SDK client, and each `*_params` name stands for a dictionary of request parameters.

**1. Create the workspace.** `create(**params)` sends POST /v1/organizations/workspaces and returns a `BetaWorkspace`. Fetch it later with `retrieve(workspace_id)` (GET /v1/organizations/workspaces/{workspace_id}), or change it with `update(workspace_id, **params)`, a POST to that same ID path. Both return `BetaWorkspace`. For the organization's workspaces, `list(**params)` sends GET /v1/organizations/workspaces and returns `SyncPage[BetaWorkspace]`.

**2. Add people.** `members.add(workspace_id, **params)` POSTs to /v1/organizations/workspaces/{workspace_id}/members and returns a `BetaWorkspaceMember`. Check the result with `members.list(workspace_id, **params)`, a GET on that path that returns `SyncPage[BetaWorkspaceMember]`.

**3. Review rate limits.** `rate_limits.list(workspace_id, **params)` sends GET /v1/organizations/workspaces/{workspace_id}/rate_limits and returns `SyncPageCursor[BetaWorkspaceRateLimit]`. To change one limit, call `rate_limits.update(rate_limit_id, *, workspace_id, **params)`, which POSTs to /v1/organizations/workspaces/{workspace_id}/rate_limits/{rate_limit_id} and returns `BetaWorkspaceRateLimit`.

**4. Archive it.** The workspaces resource has an archive method and no delete method. `archive(workspace_id)` sends POST /v1/organizations/workspaces/{workspace_id}/archive and returns the `BetaWorkspace`.

```python
workspaces = client.beta.organization.workspaces

workspace = workspaces.create(**create_params)
member = workspaces.members.add(workspace_id, **member_params)
members = workspaces.members.list(workspace_id)
limits = workspaces.rate_limits.list(workspace_id)
limit = workspaces.rate_limits.update(
    rate_limit_id, workspace_id=workspace_id, **limit_params
)
archived = workspaces.archive(workspace_id)
```